**Should my tag sync skip archived projects?**

*My job copies cost codes into claude.ai as project tags. I filter out archived projects, since I figure their tags are locked. Correct?*

Their tags aren't locked. With the Admin API's project tag endpoints, in beta for eligible Claude Enterprise organizations, you read and set tags on an archived claude.ai project just as on any other project. Reading them in the Python SDK takes the ordinary call:

```python
client = anthropic.Anthropic()

project_tags = client.beta.organization.apps.projects.tags.retrieve(
    "claude_proj_01KGp4eZNug9ri4kE35RSppq"
)
```

Keep two limits in mind. A project tag, the label that reports group usage and cost by, counts only from the time you set it, so tagging now won't relabel earlier usage. Deleted projects also behave differently from archived ones: requests for them return a `404` error.